**Excel rules in applying-brand-guidelines**

The `applying-brand-guidelines` example skill in Anthropic's claude-cookbooks repository tells Claude how to format Excel spreadsheets for its sample brand, Acme Corporation. Headers go in row 1, in bold white text on an Acme Blue background, the brand's primary blue. Borders are thin and Neutral Gray. Alternating rows are shaded light gray (#F8F9FA) for readability. Among the chart defaults is a ban on 3D effects and gradients.